**How to stop a Kubernetes install of a Claude Enterprise MCP tunnel**

Use this when one cluster leaves a tunnel that other installs continue to serve. First confirm that a remaining install works: its `mcp-proxy` log must show `request completed` with `status` `200` or `202` on the line whose `request_host` is the connector's hostname. A `401` before sign-in is expected and does not count as a pass. A missing line or another status calls for finding where the request failed.

To read that log, switch to the remaining cluster's context within 2 minutes of a tool call:

```bash
kubectl -n mcp-tunnel logs -l app.kubernetes.io/component=gateway \
  -c mcp-proxy --prefix --tail=-1 --since=2m | grep "request completed"
```

Now switch to the departing install's cluster context and name.

**With Helm**, scale to zero, wait for the pods to go, and uninstall:

```bash
kubectl -n mcp-tunnel scale deployment/mcp-tunnel --replicas=0
kubectl -n mcp-tunnel wait --for=delete pod --timeout=330s \
  -l app.kubernetes.io/instance=mcp-tunnel,app.kubernetes.io/component=gateway &&
  helm uninstall mcp-tunnel -n mcp-tunnel
```

Should the wait time out, look for a stuck pod with `kubectl -n mcp-tunnel get pods` before running the commands a second time.

**With Argo CD**, turn off automated sync before anything else. Run the scale and wait commands without `helm uninstall` and the `&&` that precedes it. When the pods are gone, delete this install's Application.

**With `kubectl apply`**, drop `helm uninstall` and the `&&` in the same way. Once no pods remain, delete from the cluster the resources in this install's manifests.